**Session budgets and suspended turns**

A budget can halt a session's turn on a self-hosted Claude Managed Agents server without ending it for good. If someone raises or removes the budget, the turn can continue. Where that is unacceptable, copy the session's files and then archive the session. No new pause of the agent is required for the archive. It is permanent, however, and the session can lose `/workspace`.